**Ultrareview's "nothing to review" refusal**

Ultrareview, Claude Code's research preview cloud review (`/code-review ultra`), refuses to run when the diff against the base is empty. The refusal names the branch or commit used for comparison and identifies your situation, for example sitting on the base branch with nothing uncommitted, or being on a branch whose commits the base already contains. It then proposes a fix suited to that case, such as switching to the branch holding your work, staging or committing local edits, or passing a different base.